**`x-mcp-header` parameters that are `null` or absent**

`x-mcp-header` marks a Model Context Protocol (MCP) tool parameter for mirroring into an `Mcp-Param-{Name}` HTTP header, but no header is sent in two cases. SEP-2243, created 2026-02-04 for the Streamable HTTP transport, says that when the parameter's value is `null`, or the parameter is not in the arguments, the client MUST omit the header and the server MUST NOT expect it. SEP-2243 is Final and kept as a historical record, so the current MCP specification is the authority on this behavior.